The ZoomInfo plugin works in Claude Code and Claude Cowork, and it requires a ZoomInfo account. There is no developer app to set up. Instead, the user connects to the hosted ZoomInfo MCP (Model Context Protocol) server and then signs in through the browser.